**Decision guide: zero, null or empty on a supplier bid record**

The supplier-bid contract of the claude-for-manufacturing plugin requires each value on a bid record to be what the supplier stated, together with where they stated it. When a supplier omits a field, the field is null and its name goes on `fields_missing`, the record's list of unsupplied mandated fields. The plugin's `absent-is-not-zero.md` rule forbids zero, a default or "probably included" in its place. The cases below apply that rule to tooling and quality.

**Did the supplier write that no tooling is needed?** If so, `tooling_price`, the one-time tooling or NRE charge, is `0`, and `tooling_note` quotes the statement. This is the only case for a zero. A bid that is silent on tooling gets null.

**Is tooling folded into the piece price?** Set `tooling_in_unit_price` to true when the supplier did that, and leave it null when the bid does not say. Record in `tooling_ownership` who owns the tooling at the end, as stated.

**What did the bid say about the quality clauses?**

| The supplier | `quality_clause_acceptance` | `clause_exceptions` |
|---|---|---|
| Accepted them all | `accepted_all` | Empty, which is allowed only here |
| Excepted some clauses | `accepted_with_exceptions` | Each excepted clause, in the supplier's words |
| Said nothing | `not_stated` | Not empty |

Silence is not consent: a bid that ignored the clauses has not accepted them, and `not_stated` is never read as accepted.

**Were other exclusions or assumptions listed?** Copy each one verbatim into `exceptions`. An empty list there means the supplier listed none.

**Was the price per lot?** Then the record carries no unit price.